Verification transfers between models, while capability does not. For a developer cutting the cost of a Claude app with an eval, this means a team of models has an opening when the task's output is something visible that can be inspected and checked. A task with such a visible, checkable artifact is among the documented exceptions where a multi-model topology is worth a preflight, although topologies are usually not pursued.